SSH can connect successfully while Claude Desktop still fails to place or start the remote server (its SSH helper) or the engine on the remote host. Diagnosis relies on the text behind **View details** on the error card: either a bracketed code like `[SESSION_LIMIT]` or the opening words of the message points to the cause. Where a cause lacks a dedicated card, the SSH remote session reports it under `Couldn't install Claude Code on <host>` or `Couldn't copy Claude Code to <host>`.